**The shopping agent's turn loop on the Messages API**

The anthropics/commerce-agents repository defines a shopping agent that a business embeds in its app for customers. The directory `shopping-agent/runtime-messages-api`, imported as the package `shopping_agent_runtime`, runs that agent's turn loop on the Messages API. Its module `orchestrator.py` holds the class `ShoppingAgent`, including the constructor and the methods `stream_turn` and `update_memory`. A host is the application that wraps this class, and the repository's four example APIs are hosts of this kind (`examples/demo_common/storefront.py`).

`ShoppingAgent` separates one-time work from per-turn work. The static prompt and the tool array are built once. Every turn then prefetches the profile, the cart and the memory facts, streams the model, runs tool calls concurrently through `shopping_agent.executor`, and yields events that the host renders.

The conversation lives in a list named `messages`, which holds everything so far and ends with the user's message. A turn adds to this list in place. It first appends its context (profile, cart, memory facts, page, clock) as a system message, and then its assistant messages and tool results. Earlier entries are never edited, so the host can store the list as it stands. A model before 5.5 gets a different loop, which passes the context as a second system block and compacts a long list.

The runtime package does not contain the agent's gates. Fencing, provenance, caps and memory validation are implemented in the `shopping_agent` and `commerce_common` packages, and `docs/safety.md` lists them.